The data retention setting of a Claude Platform workspace is locked by the act of attaching a customer-managed encryption key (CMEK), which is a key that stays in the customer's key management service. The attachment that causes the lock is irreversible: the key can't be removed from the workspace or replaced with another. Attaching therefore does two things on Claude Platform. It makes the key protect data written after it takes effect, and it locks that workspace's retention setting.